Sketching a diagram for new help-desk colleagues, Oren draws an arrow from each employee's laptop straight to Microsoft Graph, the API that serves Outlook, OneDrive, SharePoint and Teams data. His company uses the remote Microsoft 365 connector for Claude Desktop on 3P, so the arrow is in the wrong place.

Two parties share the work. Claude Desktop authenticates with an app registration that the organization creates in its own Microsoft Entra tenant. Anthropic's hosted Microsoft 365 connector service then performs the Microsoft Graph calls on the signed-in user's behalf.

Oren's corrected diagram shows the laptop reaching `login.microsoftonline.com` for sign-in and `microsoft365.mcp.claude.com` for the connector service, in addition to the base egress hosts. The service calls `graph.microsoft.com` from Anthropic's infrastructure, so devices need no egress to Graph. An organization that wants all Microsoft 365 traffic to stay between the device and Microsoft uses the local connector instead.